A school district's enrollment officer posts a file for Ravi's Slack bot, sees "On it. Analyzing now." and then nothing. Something failed in the background work, and the person who asked was never told.

The Claude Cookbook's Slack data analyst bot avoids that silence. Both the function that starts a Claude Managed Agents session and the one that handles follow-up turns wrap their work in `try/except`. On an error, they post the exception's type and message to the Slack thread with `app.client.chat_postMessage`. The follow-up function, in Python with the beta sessions API:

```python
def continue_session(session_id, channel, thread_ts, text):
    try:
        client.beta.sessions.events.send(
            session_id,
            events=[{"type": "user.message", "content": [{"type": "text", "text": text}]}],
        )
        relay_stream(session_id, channel, thread_ts)
    except Exception as e:
        app.client.chat_postMessage(
            channel=channel, thread_ts=thread_ts, text=f"Analysis failed: {type(e).__name__}: {e}"
        )
```

`relay_stream` is the bot's function that reads session events and posts results, and `app` is the Bolt for Python Slack app.